Any artifact in a hillclimb `report.html` (claude-api skill, state schema v2) can be hidden or revealed, because a Hide/Show toggle exists for all artifact types. What is revealed depends on the type. Preformatted display in a `<pre>` element is used for `json`, `text` and `code`, while pictures drawn inline come from `image` and `svg`. These type names are values of the `kind` field on an `Attachment` object.

```json
[
  { "kind": "svg", "ref": "inputs/logo.svg" },
  { "kind": "json", "ref": "inputs/order.json" }
]
```